Ana, a backend developer at an insurance broker, watches a Claude Code process appear on her Mac and vanish moments later. She suspects a crash and starts drafting a bug report, until she reads the card in the desktop app: `Your organization's launcher started a different Claude Code version`.

The stop is deliberate. Her company starts Code sessions in Claude Desktop on 3P through a corporate launcher, its own program for starting Claude Code. When that launcher runs a Claude Code version that does start but that Claude Desktop doesn't accept, Claude Desktop stops the process and shows exactly this card. Ana should pass the card's wording to whoever maintains the launcher. The launcher is meant to run the Claude Code engine at the path that Claude Desktop passes, not another copy, and sending another message only brings the same card.